To prepare a non-lawyer for a conversation with counsel about a planned termination, Anthropic's employment-legal plugin assembles seven items. They are the basics (employee, jurisdiction, reason, planned date); each high-risk flag with detail; cited findings on final pay, PTO, notices and mass-layoff rules; severance and release analysis, with angles under OWBPA, the federal law setting release requirements for employees 40 or over; unresolved questions; the claim theory the facts support; and questions for the attorney. Together these make up the attorney brief in the `termination-review` skill of the claude-for-legal repository.